Number, voice, greeting and behavior are the four things an agent can have as its own when a user creates it through a certain phone connector in Claude. The tool list for this work includes `create_agent`, `get_agent`, `list_agents` and `delete_agent`, with `list_voices` alongside them. That connector, listed in the Claude marketplace, is AgentPhone, and the feature is its agents capability.